**Rejecting bad input in your own code**

Employees at Amara's logistics firm keep submitting expense requests with no dollar amount. Her OpenAI Agents SDK version raised `InputGuardrailTripwireTriggered`, which she caught and translated into a friendly reply. In the Claude Agent SDK for Python, guardrails (checks on what enters and leaves the agent) can be plain functions that run before and after the agent loop. The rejection flow then lives in her application's code rather than a framework's.

```python
async def run_claude(msg):
    allowed, rejection = has_dollar_amount_check(msg)
    if not allowed:
        return rejection
    async with ClaudeSDKClient(options=expense_options) as client:
        await client.query(msg)
        messages = [m async for m in client.receive_response()]
    final = messages[-1].result
    ok, override = has_decision_check(final or "")
    return final if ok else override
```

Both check functions are her own, each returning a flag and a message, and `expense_options` is her `ClaudeAgentOptions`. The last event is always the `ResultMessage`. If she prefers the input check registered on the options, the `UserPromptSubmit` hook is the alternative.